**My repo has a `.mcp.json` checked in, so cloud threads in my Claude Code project get those MCP servers when they clone it, right?**

No. In Claude Code Projects (public beta), a cloud thread clones the repository but doesn't load the MCP servers defined in its `.mcp.json`. Cloud threads get their MCP tools from the connectors on your claude.ai account. Connectors are MCP servers you connect once at claude.ai/customize/connectors.

To check what a running cloud thread has at claude.ai/code, open the thread and select **Connectors** from the **+** menu beside its message box. After you add or reconnect a connector, a cloud thread picks it up following the next message you send it.